`skills/internal-comms/examples/general-comms.md` is a file in the internal-comms skill in Anthropic's GitHub repository anthropics/skills. Skills are folders of instructions, scripts and resources that Claude loads dynamically to improve its performance on specialized tasks. This particular file holds Claude's instructions for writing internal company communication that falls outside the standard formats, which it names as 3P updates, newsletters and FAQs.